**A plugin that used to run without asking**

A data analyst relies on a plugin in Claude Desktop whose tools always ran without a prompt. One morning the app starts asking him first, and he assumes the plugin is broken.

The likely explanation is a change in Claude Desktop v3.1623.4 (2026-10-22). Plugins can pre-approve tools. That release changed plugins that the app loads to ask before using those pre-approved tools when the organization's Claude Code managed settings, such as `managed-settings.json`, set `allowManagedPermissionRulesOnly`.

The change depends on that setting being present. The analyst can ask his administrator whether the company's Claude Code managed settings include `allowManagedPermissionRulesOnly`. If they do, the prompts are the intended behavior from v3.1623.4 onward.